The contract-review skill in Anthropic's Small Business plugin tells Claude to match its recommendations to the negotiating context and the power dynamic between the parties. Its gotchas file contrasts two cases: pushing back hard on a startup's first-draft agreement, and pushing back on a Fortune 500 procurement template. The file says the second is often non-negotiable on 80% of its terms, and that an unrealistic recommendation wastes the user's political capital.